With Legacy ZDR, accepting the terms for zero data retention (ZDR) on Amazon Bedrock can reach beyond your AWS account. If the Anthropic organization you chose for the setup has Legacy ZDR and also serves end customers (your company's customers) on Claude Platform, the acceptance turns on ZDR there as well. It covers each workspace that doesn't have 30-day retention. Since only eligible end customers may be offered ZDR on the models your terms cover, separate that Claude Platform traffic first and accept the terms afterward.